A user with a question for Rystad Energy's data needs to know which of the cubes in their subscription can answer it. A cube here is one of Rystad's proprietary datasets, and once the right one is known, the user needs figures that arrive with their dimensions, units and filters stated. Both jobs, locating the suitable cubes and querying one for a specific question, are done by Rystad Energy - Ask Data, a plugin in the Claude marketplace.